**I turned down one of Claude's edits, but it's still listed when I run `/replay`. That means the replay can include changes that never landed, right?**

Right. Replay Theater, the Claude Code mod behind the `/replay` command, records an edit at the moment the tool is called, by listening to the `tool.call` event and passing the call on with `next(e)`. Recording happens before the outcome is known.

As a result, an edit that you deny afterwards remains a step in the replay, and so does an edit that fails. Read the replay as the list of edits Claude attempted during the turn. A step appearing in the pane doesn't prove that the file was changed.